Local data reaches an agent's sandbox in Claude Managed Agents (beta) by way of an identifier. You send the file up once, keep the ID that comes back, and cite that ID in a file resource on the session, which mounts the file for reading and processing. The service that handles the upload is the Files API, called in Python like this:

```python
file = client.files.upload(file=Path("data.csv"))
print(f"File ID: {file.id}")
```

The printed value belongs in the resource's `file_id` field. One platform works differently: Amazon Bedrock supplies files to its sessions with no Files API involved.